**Directory endpoints: four kinds of object**

Directory endpoints, a part of the Claude Compliance API, expose how a Claude Enterprise organization is put together. They return four kinds of object:

- The linked organizations.
- The users in each of those organizations.
- The roles that each organization defines.
- Groups and their members.

A group is either a role-based access control (RBAC) group or a group provisioned through SCIM, which stands for System for Cross-domain Identity Management. Calls must use a Compliance Access Key (`sk-ant-api01-...`).